**Giving Claude Tag write access to its skills**

Claude can propose skill improvements as pull requests only when it can write to the skills repository. One prerequisite comes first: the GitHub organization has to be linked to the Claude GitHub App. The grant itself is made on a bundle. At `claude.ai/admin-settings/claude-tag`, the **Bundles** tab sits under **Claude's access**. An admin opens a bundle there, finds **What's in it**, and adds the skills repository by choosing **Add** followed by **Repository**.